A computer science student, Noor, has cloned anthropics/claude-quickstarts for a club project. She needs to know how the agent for the Linear bridge comes into existence and how to start the server.

From the `managed-agents/linear` directory of the Linear × Claude Managed Agents quickstart, two commands do it, with ant 2.0 or later for the `ant` CLI:

```bash
ant apply --yes agents environments
bun run dev
```

The first provisions the agent. It creates the agent from `agents/linear-assistant.md` and the environment from `environments/linear-assistant.yaml`, then records their IDs in `claude-lock.json`, which `src/resources.ts` reads. Running it again pushes her file edits onto the same resources. The second command runs the bridge server. Provisioning requires `ant auth login` or an exported `ANTHROPIC_API_KEY`.